Sofia has spent a week polishing the instructions for a tool that summarizes podcast transcripts. The wording is settled. Now she needs it running inside her web application and would prefer not to assemble the request by hand.

In the Anthropic Console, the step after finalizing a prompt is a click on "Get Code". Anthropic says this produces a production-ready API call that the user can deploy immediately.

The order matters: "Get Code" is described as coming after the prompt is final. Sofia first writes and tests her prompt in the Workbench, the Console's interactive environment for testing API calls, and evaluates or refines it if she wants. Then she clicks "Get Code" and deploys the resulting API call in her application.